**Q: Since Claude for Manufacturing builds a consolidated dataset, I assumed root-cause-capa pulls every input from it. True?**

No. The root-cause-capa skill deliberately reads two inputs raw. The first is the historian export of sensor and process history, because no workbook tab carries a high-frequency sensor trace. The second is the inspection export, because a computed control chart needs the measurement as the gage wrote it, not a normalized version. The consolidated dataset keeps its authority in one respect even for these inputs: on identity, meaning which lot and which work order, the dataset still wins. The skill directs Claude to *What this dataset is authoritative for* in `../../shared/contracts/consolidated-dataset.md` for those rules.